A freelance developer is about to let Claude tidy up downloads through Finder and a browser, then lock her Mac and go to lunch. She assumes locking stops any capture of the screen.

With computer use in Claude Duet for Mac, a beta feature that is off by default, Claude takes screenshots as it works, even if the Mac is locked, and saves them with the conversation. It can do anything the allowed apps can do, including changing or deleting files anywhere on the computer.

What Claude sees on screen can also contain instructions meant to mislead it, which is called prompt injection. Claude can make mistakes, no safeguards are perfect, and some actions can't be undone. Since she approves each app and not each step, the choice of apps is her main decision.